Page counts, deadlines, hours spent and the number of data sources help Claude size a workflow solution correctly. A nonprofit completing a planning template in Claude.ai would therefore skip the bare phrase "monthly reports" and record that the donor report runs 15 pages, is due by the 5th of each month, typically costs the development director 8 hours, and draws on 3 different spreadsheets. Claude Academy's workflow improvement planner sums this up as being specific about frequency and volume.